**Q: The slides are done, but the questions afterward scare me. The professors on our panel are tough. Can Claude help there too?**

It can. In the Claude.ai conversation where you built the presentation, ask Claude to anticipate the questions you're likely to get, along with counter-arguments and opposing viewpoints. Then answer them yourself and let Claude help strengthen your responses, which develops your thinking and gives you practice beforehand. You could write: "Based on this presentation, what questions might professors ask? What are potential counter-arguments or opposing viewpoints I should prepare to address? I'll give you my responses and you can help me strengthen my answers."